Therapists at a physiotherapy group turn session notes into home exercise plans with Claude. The group's developer has a signed health-data agreement with Anthropic on file and expects it to clear the way for Anthropic's enterprise safeguards program.

The agreement, a Business Associate Agreement (BAA), doesn't do that. On Claude Platform, accepting the terms of Enterprise Frontier Safeguards (EFS, in beta) gives access only to organizations that don't process protected health information (PHI), and a BAA with Anthropic doesn't change this. An organization that handles the session notes as PHI is therefore outside EFS.

A second check is the organization's settings. An organization with HIPAA readiness turned on can't get EFS. Before applying from a vendor's link, the developer should establish both things: whether the organization processes PHI and whether HIPAA readiness is on.